An ABC test, an economic-realities test, a common-law right-to-control test, a hybrid and a purpose-specific statutory test are the common types of worker classification test, and a jurisdiction may use one of them or several. That observation appears in Step 2 of the worker-classification skill, where Claude is told to research which tests currently operate for the jurisdictions and purposes found at intake. The skill is part of the employment-legal plugin in Anthropic's claude-for-legal repository.